The /call Me plugin, a Claude marketplace plugin that lets Claude call or text the user's phone, includes four hooks, each tied to an event. SessionStart runs when a session starts, and SessionEnd runs when a session ends. Stop runs when Claude finishes responding. UserPromptSubmit runs when a prompt is submitted.